**`has_more` and `next_page` in the Messages Usage API**

`has_more` and `next_page` are the pagination fields in responses from Anthropic's Admin Messages Usage API (`usage_report/messages`). A true `has_more` means more data remains. Send the same parameters again with `page` set to the `next_page` value, and stop when `has_more` is false or `next_page` is empty. In this Python loop, `url` is the endpoint address, `headers` carries the Admin API key and `params` is the original query:

```python
next_page = None
while True:
    current_params = params.copy()
    if next_page:
        current_params["page"] = next_page
    response = requests.get(url, headers=headers, params=current_params, timeout=30).json()
    if not response.get("has_more", False):
        break
    next_page = response.get("next_page")
    if not next_page:
        break
```